The **ID token signing algorithm** setting in the Claude Console is the only control over how Anthropic signs an app's ID tokens in the Sign in with Claude beta. An algorithm setting in a library or service, such as `id_token_signed_response_alg` in `openid-client` v5, changes only which algorithm that library or service accepts.